A successful call to `POST /anthropic/v1/memory_stores` on Amazon Bedrock (Claude API beta) responds with a description of the new Managed Agents memory store. Identification comes from `id`, `resource_arn` and `type`, which is `"memory_store"`. The store's settings appear as `name`, `description`, `metadata` and `backend`. Three timestamp fields follow, `created_at`, `updated_at` and `archived_at`, and `created_by` covers the creator. The object with these eleven fields is named `BetaManagedAgentsBedrockMemoryStore`.